**Project allow rules are ignored in Claude Code while `deny` and `ask` rules still work**

Allow rules that come from a project's settings take effect only once the workspace is trusted. Until then, Claude Code leaves unapplied the `permissions.allow` rules and `permissions.additionalDirectories` entries it finds in the project's `.claude/settings.json` or `.claude/settings.local.json`. Rules of the `deny` and `ask` kinds are untouched by this restriction. Claude Code reports the skipped entries in a warning that says how many it is ignoring, names the setting and file, and gives the reason "this workspace has not been trusted".